**Q: Some of us run Claude Code with an API key from Claude Console instead of the Enterprise login. Covered or not?**

That depends on whether the Claude Console organization has zero data retention (ZDR) enabled. In a Claude Enterprise organization with the HIPAA configuration applied, Claude Code with a Claude Console API key is available, and these sessions always run without the HIPAA configuration.

If the Claude Console organization has ZDR enabled, the sessions are covered under the Business Associate Agreement (BAA). The coverage comes through ZDR, not through the HIPAA configuration. If that Claude Console organization doesn't have ZDR enabled, the sessions aren't covered, and protected health information (PHI) has to stay out of them. Confirm the ZDR status of the organization behind your key first.